**I pipe clicks from both browser use and computer use into one mouse function, and the browser ones land in the wrong spot. Bug?**

The likely cause is that you're treating two coordinate systems as one. Claude's browser use tool (`browser_toolset_20260801`) expresses positions in viewport pixels, meaning they refer to the area of the page that the browser's `screenshot` member captures. The computer use tool expresses positions in pixels of the desktop screenshot. Declaring both in one `tools` array doesn't merge them; each works independently of the other. Apply browser coordinates to the viewport through your browser automation, apply computer coordinates to the desktop screenshot's space, and use the call's `toolset_name` to tell which kind you received.